At a budget review, a head of workplace technology is asked why Claude Enterprise is configured the way it is and what would happen if one setting changed. She realizes that she can describe the setup but cannot justify it.

The Claude Academy course "Deploying Claude Enterprise with Confidence" targets those gaps. It teaches learners to make and defend the five configuration decisions: Structure & Identity, Access, Governance, Spend, and Visibility. Learners also choose among the options for each decision while weighing what it costs to change their mind later. A further outcome is reading how the decisions connect and predicting how a change to one setting cascades across the others. After the 14 lessons, she should be able to answer both questions from the review.